Priya supervises a warehouse packing team and uses a shipping tracker that she made with Claude. She wants it to alert her when something needs attention and to stay within reach at the edge of her screen. Her company's IT lead wants a say in how far such tools can go.

Apps installed from Claude artifacts with "Install as app," a beta feature in Claude for Mac and Windows, can send notifications or add items to the menu bar or system tray. Priya chooses permissions for each app separately, so allowing the tracker to notify her is a decision about that app.

The IT lead has controls too if he is an admin on a Team or Enterprise plan. Team and Enterprise admins can turn app permissions (tightly controlled features such as notifications) and full access (running programs and changing files) on or off for their organization.